A developer who adds Claude as a login option needs to know which values go into the sign-in request and which come back in the ID token, the signed token that carries the account details a user approved. On Claude Platform, those values are defined as the sign-in scopes, tokens, and claims. They belong to signing in with Claude, a beta feature through which Claude users sign up for or log in to a product from its connector in Claude or from its app or website.